The specification-gaming check comes first in the math-olympiad skill, a competition math solver in Anthropic's claude-plugins-official repository. Before any solving starts, the skill explicitly asks "is this the intended interpretation?" of the problem. It describes solving the wrong reading as the #1 failure mode in prior work, where 50 of 63 "correct" answers had solved the wrong reading of the problem.